**Advising all but two, advised by only four**

Two models have a lopsided position in the pairing rules of the Claude API's beta advisor tool, where an executor (request `model`) consults an advisor (tool `model`). They can guide any supported executor except Claude Fable 5.2 and Claude Mythos 5.2. Yet when they run the request themselves, their guidance has to come from the 5.1 or 5.2 version of Fable or Mythos: `claude-fable-5-1`, `claude-mythos-5-1`, `claude-fable-5-2` or `claude-mythos-5-2`. The pair in question is Claude Fable 5.1 and Claude Mythos 5.1, with the IDs `claude-fable-5-1` and `claude-mythos-5-1`.